An hour into a Claude Code session, game developer Noor realizes the bug isn't in the engine folder where she started. It sits in the level editor, a different directory. Her habit has been to quit, change folders in the shell and start a new conversation, explaining the problem all over again.

The `/cd` command fits this moment. Claude Code 2.1.169 (June 8, 2026) added it to move a session to a new working directory, the folder the session operates in. It does so without breaking the prompt cache mid-session.

Noor stays in the conversation, uses `/cd` to move the session to the level editor's directory, and carries on debugging with the same session and an unbroken prompt cache. Running `claude --version` tells her whether her install has reached 2.1.169, the release that brought the command.